**Can I look up which profile or organization holds the link?**

*I expected the `user_profile_already_linked` error in Claude Platform OAuth linked billing to include the conflicting profile, or the Console to show me which organization each profile is tied to. Where is that?*

Neither is available in this beta. The error leaves out the name of the profile holding the connection, which is the record tying a Claude organization to one of your user profiles. Anthropic also doesn't reveal the organization a profile is linked to.

What you can see, on the User profiles page at platform.claude.com/customers/user-profiles, is whether a profile shows as **Linked**. When you find a linked profile for this customer, ask the customer to confirm that the organization behind it is theirs before you rely on it.